**How to page through the Claude API model list with curl**

`GET /v1/models` returns the available Claude models one page at a time, 20 per page by default, with more recently released models first.

1. Request the first page. The call carries a version header and the API key as a bearer token:

```bash
curl https://api.anthropic.com/v1/models \
    -H 'anthropic-version: 2026-10-21' \
    -H "Authorization: Bearer $ANTHROPIC_API_KEY"
```

2. Find the pagination fields. At the top level of the JSON, next to the `data` array of models, sit `first_id` and `last_id` (each a string or null) and `has_more` (a boolean).

3. Check `has_more`. It tells you whether further results exist in the direction you requested. When it is `false`, you have reached the end in that direction.

4. Move forward with `last_id`. This value is the ID of the final entry in `data`. Send it as the `after_id` query parameter to get the next page. Here the shell variable `LAST_ID` holds that value:

```bash
curl "https://api.anthropic.com/v1/models?after_id=$LAST_ID" \
    -H 'anthropic-version: 2026-10-21' \
    -H "Authorization: Bearer $ANTHROPIC_API_KEY"
```

5. Move backward with `first_id`. This value is the ID of the opening entry in `data`, and sending it as `before_id` returns the previous page:

```bash
curl "https://api.anthropic.com/v1/models?before_id=$FIRST_ID" \
    -H 'anthropic-version: 2026-10-21' \
    -H "Authorization: Bearer $ANTHROPIC_API_KEY"
```

To collect the whole list, repeat steps 3 and 4, taking a fresh `last_id` from each response. The `limit` parameter accepts `1` to `1000` if a different page size suits the job.